"AI capabilities and limitations" is a Claude Academy course meant to give learners an accurate mental model of what large language models can and cannot do. Its topics are next-token prediction, knowledge, working memory, steerability and context limits. The course is made up of 13 lessons and 1 quiz and takes 3.5 hours.